**We ship our Claude tool agent to real users next week. The loop exits on `if response.stop_reason != "tool_use": break`. Any gaps?**

Two. First, that Python SDK line treats every other stop reason identically, so a response that ended with `max_tokens` leaves the loop exactly as a completed answer would. Add handling for the Claude API's other stop reasons, `max_tokens` among them, before production.

Second, a `while True` loop keeps sending requests for as long as Claude keeps asking for tools. One assistant turn can span several requests, so set a limit on how many a single turn may make and decide what your agent does on reaching it.

While making these changes, keep appending each response whole, thinking blocks included, and don't edit earlier history.